**Q: Half my records live in spreadsheets and my inbox. I assume Claude for small business is useless until I hook it up to proper software like QuickBooks, right?**

No. Anthropic says every workflow in Claude for small business also runs from a spreadsheet, a PDF or a forwarded email, so an owner with unconnected tools can still use it. Connections do help, though: according to Anthropic, the workflows get better as you connect more tools. The named integrations are Intuit QuickBooks, HubSpot, Shopify, Stripe, Gusto and Canva, and Anthropic counts 25 more beyond those six. You can begin with the files and emails you already have and link tools as you go.